**Q: Max context on Claude Opus 5? And is the default smaller than that?**

The two are the same number. Claude Opus 5 has a 1M token context window, and 1M is both the default and the maximum, so there is no smaller standard window and no larger one above it. The context window is the amount of text, measured in tokens, that the model can work with at once. Behavior holds up as it fills: Claude Opus 5's instruction following, tool calling and reasoning stay consistent throughout the window.